**Q: where do i get the environment key for my sandbox worker? also want its sessions to read from a memory store. platform = Claude Models on Google Cloud (Anthropic managed)**

You don't use one there. On Claude Models on Google Cloud (Anthropic managed), a self-hosted sandbox worker authenticates with Google Cloud credentials, not an environment key, so those are the credentials to give it.

The memory store plan won't work on this platform: sessions that run on a self-hosted worker can't use memory stores. Remove that dependency from those sessions before you build.

Self-hosted sandboxes are in beta on this platform, and the worker is code you write against the Environments Work endpoints, since `ant beta:worker` and the SDK worker helpers are unsupported.